When the message box in Claude stops offering separate "Chat" and "Cowork" options, the user has been given the new Claude experience, in which chat and Claude Cowork are combined. People on Pro, Max, and Ultra plans can have this experience. For Team and Enterprise plans there is a condition: Chat and Cowork unified must be turned on. Steps for tasks such as creating a Cowork project may differ in appearance for these users.